The link between a cloud platform and the organization that holds your user profiles (records of end customers, used to attribute Claude requests) involves a different object on each cloud.

| Platform | What you link |
| --- | --- |
| Amazon Bedrock | Your AWS account |
| Vertex AI | Your Google Cloud project |
| Microsoft Foundry | The organization that holds your Foundry resource |

The Foundry row applies only to deployments hosted on Anthropic. On all three platforms, the link must be in place before any profile ID is sent with a request.